An event organiser who wants Claude to add, change or remove an event occurrence has a tool named for each action: `event_occurrence_create`, `event_occurrence_update` and `event_occurrence_delete`. Looking occurrences up is covered by `event_occurrence_by_id_get`, named for a lookup by ID, and by the plural `event_occurrences_get`. This set of five belongs to the Ticket Tailor plugin, which works with a Ticket Tailor box office account.